A graduate student wants to ask Claude questions about a paper and see which passages support each answer. He has started writing a script to extract the PDF's text and cut it into sentences by hand.

The Claude API citations feature makes that script unnecessary. The PDF's content is provided as base64-encoded data, and its text is automatically chunked into sentences. With the Python `anthropic` SDK:

```python
import base64
import anthropic

client = anthropic.Anthropic()  # pass api_key=... with your key
with open("paper.pdf", "rb") as f:
    pdf_data = base64.b64encode(f.read()).decode()

pdf_response = client.messages.create(
    model="claude-sonnet-5-5",
    max_tokens=2048,
    messages=[{
        "role": "user",
        "content": [
            {
                "type": "document",
                "source": {"type": "base64", "media_type": "application/pdf", "data": pdf_data},
                "title": "My Paper",
                "citations": {"enabled": True},
            },
            {"type": "text", "text": "What is the main idea of this paper?"},
        ],
    }],
)
```

The resulting citations use the page location format. Images in the file are processed, but only text content can be cited at this time. Citations are supported on all current Claude models.